Status lines on a global mobile gaming-lobby app are short, but there are about a billion of them each month. The engineering lead fears that running every one past a language model is unaffordable.

Data size is an important factor in picking a Claude model for moderation. When costs are a concern, Claude Haiku 5.5, a smaller and cost-effective model, is an excellent choice. Anthropic has estimated this scale: 1 billion posts of 100 characters, giving 28,600 MTok (million tokens) of input and 1,500 MTok of output.

- Input: 28,600 MTok at $0.10/MTok is $2,860
- Output: 1,500 MTok at $0.50/MTok is $750
- Monthly total: $3,610 USD

The lead can treat $3,610 as a planning figure only. It is based on Anthropic's batch processing prompt for moderation, and actual costs might differ.